**Does Claude Desktop send telemetry straight to our collector, or through the Claude apps gateway?**

Through the gateway. The configuration Claude Desktop fetches from `/user/bootstrap` can include an OTLP (OpenTelemetry protocol) endpoint that points at the gateway itself, along with the identity attributes of the signed-in user. Exports that arrive at that endpoint are relayed by the gateway to the destinations you listed in `forward_to`.

Two settings in `gateway.yaml` control this: the gateway includes the endpoint and the identity attributes when both `telemetry.forward_to` and `listen.public_url` are set. If Claude Desktop telemetry isn't reaching your observability stack, confirm first that neither of those two values is missing.